# Briefing: how Claude Commerce Agents reaches outside systems

**Subject.** The integration model of Anthropic's `commerce-agents` repository, which holds a customer-facing shopping agent and a back-office merchant agent.

**No connectors are included.** The repository ships no MCP connectors. Both agents get to a business's systems through their backend interfaces, which the deployment implements.

**When an official connector matters.** If an official connector is the source of record for some data, that connector is the integration target. The README names three groups:

- Analytics warehouses: Snowflake, BigQuery, Databricks, Amplitude
- Finance: Stripe, Square, PayPal, QuickBooks
- Delivery: Slack, Google Drive, Gmail

**A commerce platform's own MCP server.** A platform may provide an MCP server for catalog, cart or checkout. A backend method calls that server on the server side. On Managed Agents, the hosted path, the manifest mounts it next to the server for the agent's role. The provenance gates remain in front of every write.

**Credentials and ordering.** The host holds a credential for each session, and every backend method uses it to call the business's service server-side. The model gets the result of the call and nothing more. A flow with a required sequence of steps has that sequence enforced by the backend. `docs/backends.md` covers these two topics along with checkout, products with options, and figures that a platform cannot supply.

**Where the model calls go.** The runtimes accept any `anthropic` client through the `client=` argument, while the Agent SDK runtimes pick up the platform from the CLI environment. `docs/deployment.md` describes GCP Vertex AI, AWS Bedrock, Microsoft Foundry and gateways.